**NetSuite and Infor M3 compared: ERP scope in Claude for Manufacturing**

The `onboarding` skill in Anthropic's Claude for Manufacturing plugin collects the same ERP answers whichever system a plant runs, asking them in M3's terms when the ERP is Infor M3. The differences below come from its `erp-scope.md` reference.

**Part revision.** In general the revision is recorded as a named field (such as `custitem_revision`), as the item-ID suffix with its pattern (in `PN-10047-A`, the letter after the last hyphen), or as absent from the ERP and shown on the drawing only. M3's item record holds no revision, the reference states, which leaves the suffix or the drawing. Both `quote-build` and the revision hard stop in `supplier-quote-request` read this setting, and skills are told never to infer the suffix pattern themselves.

**Cost fields.** NetSuite is customised, so one idea can live in several fields. Onboarding records which field holds each cost and the order in which skills read them.

| Read order | Usual NetSuite field | Infor M3 |
|---|---|---|
| 1 | `standardcost` (only with Standard Costing on) | last purchase price from purchase order lines |
| 2 | `averagecost` | a supplied cost |
| 3 | `lastpurchaseprice` | |
| 4 | `cost` (purchase price) | |

Standard cost is not available from M3 to this plugin, so it goes on the gaps list.

**Plant boundaries.** The general scope asks for subsidiary, locations and parts. With M3, company and division come from `MNS150MI_GetUserData_CurrentUser`, and the user is asked which facilities, warehouses and items belong to the plant. The user's defaults are proposed, never assumed.

**An extra M3 question.** Onboarding asks what unit the plant's work centers use to report setup and run time. Operation times stay uncosted until that unit is recorded.